Employees at a brewery type a budget number into their first prompt so that a script can later sort Cowork cloud sessions by department. Typos break the pattern match every week.

Session tags replace this workaround at eligible Claude Enterprise organizations. A user can set a tag, such as a cost code, on a session that they own and that isn't in a project. Both Compliance API remote session endpoints return it in a `tags` object with the same format as a chat's `tags`:

```json
"tags": {
  "cost_code": "CC-4410"
}
```

`GET /v1/compliance/apps/sessions/remote` shows `tags` on each entry. For one session's current tags, read `session.tags` in the response from `GET /v1/compliance/apps/sessions/remote/{session_id}/messages`. If the API can't read the tags of even one session, the whole request returns a 503, and the script should retry it with backoff.